After an operations engineer raised a cosmetics shop's pilot from one server process to two, testers reported carts that emptied between messages and chats that forgot earlier turns. No error appeared in the logs.

The cause lies in the reference pieces of `anthropics/commerce-agents`. The reference `SessionStore`, the mock backends' carts and `ChangeLedger` all live in one process's memory. A second worker silently splits sessions and carts between processes, so a request that reaches the other worker does not see what the first one holds.

The commerce-builder plugin's `/scaffold-commerce-agent` command states the rule: run one worker until three replacements are in place, namely the app's own session store, the real cart service and a change store. The engineer drops back to a single worker and scales out only after those replace the in-memory versions.